`numbering: { config: [...] }` is the part of a `Document` in the `docx` JavaScript library where lists are defined. Every entry in the array carries a `reference`, which is the list's name, and a `levels` array describing each level's format, marker text, alignment and indent. The `docx-js.md` tutorial in the resume-generator demo of anthropics/claude-agent-sdk-demos defines its bullet list like this:

```javascript
numbering: {
  config: [
    { reference: "bullet-list",
      levels: [{ level: 0, format: LevelFormat.BULLET, text: "•", alignment: AlignmentType.LEFT,
        style: { paragraph: { indent: { left: 720, hanging: 360 } } } }] }
  ]
}
```